A terminal value exit multiple needs a reference point, and the peers' median EV/EBITDA (enterprise value to EBITDA) supplies it. Revenue projections are measured against peer growth rates, margin assumptions against peer margins, and the result of the discounted cash flow model is sanity-checked with the peers' median EV/Revenue multiple. Those are the four comps outputs that the DCF command tells Claude to capture; the command belongs to the financial-analysis plugin in Anthropic's GitHub repository anthropics/financial-services.